**Q: "Call advisor before substantive work": is grepping the repo substantive? Where's the line?**

Looking for files counts as orientation, so it comes before the call. Anthropic's suggested timing block for Claude's advisor tool (beta), which lets an executor model consult a stronger advisor model, splits activity into two kinds:

- **Orientation:** finding files, fetching a source, seeing what's there.
- **Substantive work:** writing, editing, declaring an answer.

When a task needs orientation, the executor does it first and then calls `advisor()`. The call has to land before the executor writes anything, commits to an interpretation, or builds on an assumption. For a refactor, listing the modules and reading the function in question can precede the call, while the first edit waits until the advice is back.